Getting faster, cheaper responses from Claude does not always require switching models. A developer can ask the same model to use fewer tokens and accept a modest loss of capability, or ask it to use more tokens when thoroughness matters most. On Claude Platform, the control for this trade between thoroughness and token efficiency is called the effort parameter.